**Q: How does Anthropic's ap-processor skill signal that it isn't sure it read an amount correctly?**

Every field extracted by the ap-processor skill, part of Anthropic's Small Business plugin, gets one of three confidence tags:

- **High:** machine-readable text, or a number that foots (adds up) against the bill's lines
- **Medium:** read from an image but internally consistent
- **Low:** glare, cropping, handwriting, or a total that does not foot

The tag has a practical consequence for money fields. Low-confidence amounts are surfaced to the owner by vendor and invoice number, and the skill never uses them to build a payment run until the owner confirms them.